Sofia, a graduate researcher, started a Claude Code conversation in her thesis repository with a custom agent, an agent she defined for that project. Today she resumes it from her home folder and wonders whether she must copy the agent file there.

Usually she doesn't have to. On resume, Claude Code v2.1.216 and later looks for the agent in two places, in order. The first is the session's original directory, searched only if she has trusted that workspace. The second is the directory she resumes from.

When neither search finds the name, the session resumes with the default tools and a warning that the agent "is no longer available". That warning lists only the directories Claude Code actually searched, so an untrusted original directory won't appear in it. Running Claude Code there once and accepting the trust dialog makes it searchable.